**Notes go in files under the mount**

An agent that saves memories writes them as files inside a folder. The shopping agent in the April 24, 2026 Claude Cookbook example (default model `claude-sonnet-4-6`) stored what it learned as `preferences.md` beneath `/mnt/memory/shopper-preferences/`, and on the customer's return it ran `ls /mnt/memory/shopper-preferences/` to see what was there. That folder is the mount path of a Claude Managed Agents memory store, a persistent container for text files available in public beta. Treat the mount path as a directory, never as one file.